**Q: Do I have to send a second request just to check my rate-limit status after getting Claude's reply? That seems wasteful. PHP, if it matters.**

One request is enough. Make the call through `->raw` in the Claude API PHP SDK and you get the HTTP response, which carries the headers and can also be turned into the usual message. `getHeaderLine()` reads a header, and `parse()` returns the normal result:

```php
$response = $client->messages->raw->create([
    'model' => 'claude-opus-5-6',
    'maxTokens' => 1024,
    'messages' => [['role' => 'user', 'content' => 'Hello']],
]);

$remaining = $response->getHeaderLine('anthropic-ratelimit-requests-remaining');
$tokensReset = $response->getHeaderLine('anthropic-ratelimit-tokens-reset');
$message = $response->parse();
```

Pass the parameters as one array, since raw methods take no named arguments. When the call fails, the headers are on the exception's `$e->response`.